`toolrunner.NewBetaToolFromJSONSchema` is the recommended and easiest way to define a tool for Claude in the Anthropic Go SDK. It takes a name, a description and a handler function, generates the tool's schema automatically from the `jsonschema` tags on the handler's input struct, and returns the tool and an error.

```go
type GetWeatherInput struct {
	City  string `json:"city" jsonschema:"required,description=The city name"`
	Units string `json:"units,omitempty" jsonschema:"enum=celsius,enum=fahrenheit,description=Temperature units"`
}

weatherTool, err := toolrunner.NewBetaToolFromJSONSchema(
	"get_weather",
	"Get current weather for a city",
	func(ctx context.Context, input GetWeatherInput) (anthropic.BetaToolResultBlockParamContentUnion, error) {
		return anthropic.BetaToolResultBlockParamContentUnion{
			OfText: &anthropic.BetaTextBlockParam{
				Text: fmt.Sprintf("Weather in %s: 72°F, sunny", input.City),
			},
		}, nil
	},
)
```